**Q: What gets deleted when I remove the last copy of a Claude Code plugin, and can I hold on to its files?**

Uninstalling a plugin's only remaining installation deletes its options, its secrets and its data directory at `~/.claude/plugins/data/<id>/`. To preserve the directory from the shell, add `--keep-data`:

```bash
claude plugin uninstall formatter@my-marketplace --keep-data
```

Inside a session, choose **Yes, uninstall and keep its data** when `/plugin` asks about the data. Either choice retains the data directory.

The directory also survives when a different installed plugin uses the same folder, for instance one whose ID differs only in letter case. And if Claude Code can't read back the list of installed plugins after the removal, the options, secrets and directory all stay.